Sessions in Claude Managed Agents (beta) are stateful resources, and a session's transcript persists until you delete it. The session event stream, the feature for sending events and streaming responses, is not eligible for Zero Data Retention (ZDR). A single exception exists, and it covers self-hosted Managed Agents under Legacy ZDR.